**`message_start` followed only by pings**

`message_start` is the first response event of a stream. Behind a Claude apps gateway whose upstream is not `provider: anthropic`, a stream can deliver `message_start` and then carry only keepalive pings during a long thinking pause. With default settings, Claude Code ends such a stream after about 12.5 minutes. It then re-sends the request without streaming and retries. When the reply to one of those requests is slow, it hits the proxy's timeout, which produces the `504` errors.